Seven MCP granular scopes, all on one General app that uses user-level OAuth, make up the minimum the Zoom plugin recommends for its main Zoom MCP connector. One is for AI Companion: `ai_companion:read:search`. Two are for meetings: `meeting:read:search` and `meeting:read:assets`. Two cover cloud recordings: `cloud_recording:read:list_user_recordings` and `cloud_recording:read:content`. The last two are for Zoom Docs: `docs:write:import` and `docs:read:export`.